The Claude in Chrome extension, when connected to Claude Code, carries out browser actions in a visible Chrome window in real time, so you can watch each step as it happens. Claude stops at two kinds of pages: login pages and CAPTCHAs. On encountering either one, Claude pauses the task and asks you to handle it manually.